Lucía is retiring from her work as a wedding planner and tidying up her online accounts. Her Claude Max account is on the list, and it still holds money she prepaid for going beyond her plan's limits. She assumes the remainder will return to her card once the account is gone.

It won't. The money is held as usage credits, the pay-as-you-go balance on Pro, Max and Ultra plans, and deleting a Claude account forfeits whatever is left, with no refund. Lucía should spend the balance first, while her paid plan is active, and delete afterward. Refunds exist for other cases: credits bought directly from Anthropic come back on an in-place Team upgrade, a move to an organization, a Start fresh closure or a domain claim deadline closure, and exceptions apply under local law or for fraud.